Every Monday, Oluwaseun, who coordinates volunteers at a food bank, types the same greeting into the group's Zoom channel. He writes a little JavaScript and would like a script to post it under his own name.

The `build-zoom-team-chat-app` skill in the Zoom plugin of Anthropic's `knowledge-work-plugins` repository shows the call. It belongs to the Zoom Team Chat API, which sends messages as a real authenticated user and uses User OAuth. The script makes a POST to `https://api.zoom.us/v2/chat/users/me/messages`, passes the access token in an `Authorization: Bearer ${token}` header, and sends a JSON body with two fields. `message` holds the text, and `to_channel` holds the channel ID.

```javascript
// Team Chat API
await fetch('https://api.zoom.us/v2/chat/users/me/messages', {
  method: 'POST',
  headers: { 'Authorization': `Bearer ${token}` },
  body: JSON.stringify({
    message: 'Hello!',
    to_channel: 'CHANNEL_ID'
  })
});
```

Oluwaseun swaps in his greeting and his channel's ID.